To receive both results of an EDR (endpoint detection and response) sensor install in Claude's virtual machine, an organization on Claude Desktop 5.1231.0 or later can keep the default log level of `error`, because only `off` stops the completed and failed events from reaching its OpenTelemetry collector. On earlier versions, `lam_vm_edr_extension_install_completed` arrives only when the level is `info` or `debug`. The setting that holds this level is `otlpDesktopLogLevel`.